**Sending an end customer to the Verification Portal**

A platform that needs to send one of its end customers to the Verification Portal can have the Claude API create a link for that purpose. The link is made for a specific user profile, the platform's registration of that customer, which is identified by `user_profile_id` in the path. The call is a POST to the profile's `action_urls` path, and the endpoint is named Create Action URL.

```
POST /v1/user_profiles/{user_profile_id}/action_urls
```